A data engineer joins Claude Code access changes to her company's repository inventory by name. After `acme/web` was renamed `acme/storefront`, rows stopped matching, and one entry showed a bare number where a name should be.

She should join on IDs. In the Compliance API feed (`GET /v1/compliance/activities`), a `ccr_agent_proxy_profile_updated` activity describes changes to a Claude Code agent proxy profile, a reusable bundle of access policy. Within `github_access_changes`, the numeric GitHub IDs in `repo_ids_added` and `repo_ids_removed` are the authoritative identity of the repositories, and access is enforced against IDs, not names. They follow the same order and the same 100-entry cap as `repos_added` and `repos_removed`.

The names are display-only labels resolved when the event was recorded, so they may lag a rename. When a name is unavailable, the numeric repository ID is listed in its place, which explains the bare number.